At a garden-supply chain, staff tablets answer questions about plant care, and whoever asks first after opening waits noticeably longer than everyone who follows. That first call has to process the long system prompt with nothing cached yet.

Cache pre-warming on the Claude Messages API targets this delay. When the application starts, or on a scheduled interval, it sends a request with `max_tokens: 0`. The API reads the prompt, writes the prompt cache at the `cache_control` breakpoint and returns without generating output. Order matters: real staff questions should go out after the pre-warm call has completed, so the shared prefix is already stored.

The breakpoint belongs on the system prompt, not on the placeholder user message. The pre-warm is charged as a cache write if the prefix is not yet cached, and the default entry lasts 5 minutes.